Thinking enabled at a lower effort level is the primary mitigation for two output artifacts that Claude Opus 5 can occasionally show when thinking is disabled: tool calls written out as text, and internal XML tags leaking into the visible response. Effort is the parameter that governs how much the model thinks, so lowering it controls token cost while thinking stays on. For most tasks, Claude Opus 5 with thinking at `low` effort performs better than it does with thinking disabled at similar cost.